**Q: Does Claude Code upload my whole repository somewhere when I start it?**

No. Claude Code runs on your own machine and reads source files locally. What goes to the API is limited to the portions needed for the current task, sent so that a response can be generated. The repo as a whole is neither indexed nor uploaded.

Two actions on your part send more than that. If you submit a report with the `/feedback` command, or if you choose to share your session transcript after a survey, that conversation is sent to Anthropic, and any code appearing in it goes along too.